# Annotated trace: one computer use turn with Claude Opus 5.5

This trace follows a single exchange on the Claude API, using the Python SDK. The request declares the computer use tool:

```python
import anthropic

client = anthropic.Anthropic()

response = client.messages.create(
    model="claude-opus-5-5",
    max_tokens=1024,
    tools=[{"type": "computer_toolset_20260801"}],
    messages=[{"role": "user", "content": "Install the drawing app from the installer on my desktop."}],
)
```

**Note 1.** The lone `tools` entry is an Anthropic-defined client toolset. It supplies 17 member tools, `screenshot`, `left_click`, `type` and `zoom` among them.

**Note 2.** The version matters for this model. Claude Opus 5.5 on the Claude API accepts the toolset exclusively, and declaring an earlier computer use version produces a 400 error.

Later in the task, a response's content might hold these blocks:

```json
[
  {
    "type": "tool_use",
    "id": "toolu_01WkoTUvSHDzTBu2xnGk8Ep8",
    "name": "left_click",
    "toolset_name": "computer",
    "input": { "coordinate": [512, 742] }
  },
  {
    "type": "tool_use",
    "id": "toolu_017nJn3RgSCkTMwuZDb4uUov",
    "name": "screenshot",
    "toolset_name": "computer",
    "input": {}
  }
]
```

**Note 3.** Each block names one member in `name`, and `"toolset_name": "computer"` identifies the toolset that it belongs to. Two calls in the same turn make a batch action, which is common with this toolset.

**Note 4.** Nothing has been clicked yet. The application runs each call in order, in an environment that the developer controls, and returns one `tool_result` block per `tool_use` block.

**Note 5.** Suppose the button at `[512, 742]` accepts the installer's terms of service. That step requires affirmative consent, so the recommended precaution is to ask a human to confirm it. The same applies to accepting cookies, completing financial transactions and any decision that might carry meaningful real-world consequences.